Each month, the operations manager at a scheduling-software startup must tell the board how much repeating income the company has, how much came from new sign-ups and upgrades, and how much was lost to downgrades and cancellations.

The Windsor.ai for Finance plugin for Claude includes a command for that summary:

```
/mrr-report
```

MRR stands for monthly recurring revenue. The command reports the MRR figure itself, along with new, expansion, contraction and churned MRR, and it also reports active subscriptions. Those four movements line up with the board's questions about sign-ups, upgrades, downgrades and cancellations.

The data for `/mrr-report` comes from Stripe or Chargebee. The plugin as a whole covers six services, but this command names only those two, so her subscriptions need to be in one of them.